`FileParam::fromString()` in the Anthropic PHP SDK prepares content that is already in memory for upload to the Claude Files API. Its arguments are the contents, a filename and a `contentType`. The class is `Anthropic\Core\FileParam`, and the returned object is passed as `file:` to `$client->files->upload()`, which needs SDK 0.43.0 or later and no beta header.

```php
use Anthropic\Core\FileParam;

$file = $client->files->upload(
    file: FileParam::fromString($content, 'name.txt', contentType: 'text/plain'),
);
```